Amara runs a searchable directory of remote Model Context Protocol (MCP) servers and would like to rank them by what they can do. She drafts a request asking that every server's public description carry its list of tools.

SEP-2127 (created 2026-01-21) already weighed this for MCP Server Cards, the static documents describing remote servers, and left out primitives (tools, resources and prompts). It argues that including them prematurely carries two risks: dynamic servers, whose primitives vary by user or configuration, could be disadvantaged, and clients could be encouraged to rely on information that may be incorrect.

The proposal says a follow-on SEP should address the prerequisites, such as variant enumeration and clear consumer contracts, before primitive advertisement is added. Amara can index identity, endpoints and protocol versions from cards, and aim her request at those prerequisites.